An organization may keep its knowledge in several sources, and an employee may need to look across them for an answer. Claude, Anthropic's AI assistant, serves that need with a project, meaning a dedicated workspace, that is set aside for searching the organization's knowledge sources. The feature that provides this project is called Enterprise Search.